A small business owner running a campaign may prefer a tool that the workflow doesn't name or that isn't hooked up yet. Anthropic's Small Business plugin (anthropics/knowledge-work-plugins) accounts for this in canva-creator, the skill that executes a campaign from an approved brief. Its named connectors mark what has been tested and do not set a hard limit, so in this situation Claude is told to offer another skill, `build-connector`.